**Q: What are these `slch_` and `slws_` strings, and can I work them out in advance from Slack's IDs?**

They are the Claude Tag API's own identifiers: `slch_` starts the ID of a Slack channel, and `slws_` starts the ID of a Slack workspace. They are separate from the IDs that Slack assigns, and there is nothing to obtain in advance. An ID exists only after the channel or workspace is set up, which means that Claude Tag holds a settings record for it. Once it is set up, find the ID by filtering List Slack Channels or List Slack Workspaces by Slack's own IDs. The Claude Tag API is in beta and open only to Claude Enterprise organizations.